**Severity floor in dpa-review**

The `dpa-review` skill in Anthropic's privacy-legal plugin carries severity from an upstream output as a floor. It follows the cross-skill severity floor rule found in the `## Shared guardrails` section of the plugin's CLAUDE.md. In practice, a processing activity that the earlier triage rated 🔴 cannot be quietly downgraded to 🟢 in the Data Processing Agreement review. A demotion is possible only openly: the skill requires that it be stated and explained.